**Why would the list of tools on an MCP server change after I've already fetched it?**

Because a Model Context Protocol (MCP) server's tool set isn't necessarily fixed. Tools may come and go depending on the server's own state, on external dependencies the server relies on, or on the permissions of the user. This is one of the main reasons MCP includes a notification system. In protocol version 2026-07-28, a client opts in by sending a `subscriptions/listen` request with `"toolsListChanged": true` in its `notifications` filter. A server that declared `"listChanged": true` in its tools capability can then send `notifications/tools/list_changed` on that stream, and the client typically reacts by calling `tools/list` again. Delivery is best effort, so clients should also poll.